Operators set and reason about option values as they stand before a program rewrites them through normalization. A condition describing when a security check runs therefore has to be stated in those operator-set values, after accounting for the order in which settings resolve and for writes where one option overrides another. Claude derives such a condition for every point where a check executes, starting at the check and tracing back to the options. This is how the configuration interaction audit in the Claude Security plugin for Claude Code begins its search for option combinations that disable enforcement.